**I just got read access to our prod logs. Green light to build the Claude eval set from them?**

Not yet. Read access shows that the data is available today, and an eval for a Claude app also needs data that is usable in practice. Before pulling any sample, get two answers. Will a retention policy force you to delete this data? Does it contain PII (personally identifiable information) that can't sit in a repo?

The concern is repeatability. If the inputs have to be thrown away, you cannot re-run the eval next quarter, which makes it worse than a synthetic eval that you can re-run. A yes to either question calls for a workaround, such as storing only identifiers or using anonymized or rewritten inputs.